**The three buckets of the inbox-manager skill**

Anthropic's Small Business plugin, published in the knowledge-work-plugins repository on GitHub, includes a skill called inbox-manager. Its triage rules reference sorts a business owner's email into three groups, called buckets: "Needs you," "Drafted" and "Handled." According to the reference, the whole value of the skill is that the first bucket is short and correct.

The first bucket, "Needs you," admits an email only if the owner personally has to do something. Seven signals serve as the test: a decision only the owner can make, money moving, an unhappy customer, a hard deadline, a commitment already promised, anything legal or regulatory, and changed payment details.

Most mail lands in the second bucket, "Drafted." Each email there has a reply already written and waiting for the owner's yes. Typical contents are routine customer questions, scheduling back-and-forth, supplier confirmations, and requests that the owner has answered a dozen times before. The rules describe the owner's job on this bucket as skimming and approving, not thinking.

"Handled," the third bucket, covers receipts, newsletters, shipping notices, calendar invites that were already accepted, platform notifications and automated reports. The skill tells Claude to report these as a count with categories and never as a list. The model line in the rules reads: "41 handled — 22 receipts, 9 newsletters, 6 shipping, 4 platform notices." The report takes one line, and the owner can ask to see any category.